On the factory floor of a furniture maker, machines reach the internet only through a proxy server. A Python script that turns shift notes into maintenance summaries with Claude works on the developer's laptop and now has to run on one of those machines.

The Anthropic Python SDK accepts a custom HTTP client as `http_client`, and the proxy address belongs there. `DefaultHttpxClient` is the class to build it with, since it keeps the SDK's defaults, such as timeouts and connection limits:

```python
from anthropic import Anthropic, DefaultHttpxClient

client = Anthropic(
    http_client=DefaultHttpxClient(proxy="http://my.test.proxy.example.com")
)
```

One interaction matters if the script later gains a custom transport. Given both `proxy` and `transport`, `DefaultHttpxClient` sends requests through the proxy, and the transport is not used.